**Getting a session object on a Zoom Cobrowse customer page**

A customer's web page needs a session object before it can begin a cobrowse session with a support agent. The partner-built Zoom plugin for Claude, in the anthropics/knowledge-work-plugins repository, shows in its Cobrowse SDK get-started guide that this object arrives through a callback. The callback checks `success` first, uses `session` only in that branch, and reads `error` if setup failed. The call that takes the settings and this callback is `ZoomCobrowseSDK.init`.

```javascript
ZoomCobrowseSDK.init(settings, function ({ success, session, error }) {
  if (!success) {
    console.error("SDK init failed:", error);
  }
});
```